Saving an API key in Claude Science (beta) requires a plugin that lists the site. Without one, no key can be stored, and the alternative for some services is signing in through a connector. If a covering plugin exists, add it or switch it on, allow the site should a plugin update have left it waiting, and take it out of your allowed websites. On Team and Enterprise plans, allowing and removing the site are an Owner's tasks. These are the fixes for a site missing from **Settings > Capabilities > Credentials**.